Prerequisites for the MCP tunnel Helm chart (Claude Platform, research preview) include three items on the infrastructure side:

- A Kubernetes cluster that you can deploy to with `helm` and `kubectl`.
- Outbound connectivity from that cluster to `api.anthropic.com` on 443 TCP, and to the tunnel edge on 7844 over both TCP and UDP.
- At least one running MCP server that the cluster can reach at the address you configure under `gateway.config.routes`.

A way for the chart to authenticate to the Tunnels API is needed as well.